**A grant "is tainted, so must be replaced."**

"is tainted, so must be replaced." is a message Terraform can show about a grant in the plan for a Google Cloud bucket used as customer-owned storage in Enterprise Frontier Safeguards (beta) on Claude Platform. Do not apply that plan. Check whether the grant is in Google Cloud. If it is, run `terraform untaint` with the grant's address. If it isn't, run `terraform state rm` with the address, then apply again.